`featuresOptions` is the object in a Zoom Video SDK UI Toolkit session config that switches individual features on or off, each with an entry such as `video: { enable: true }`. The Zoom plugin's pre-built video UI guide, in Anthropic's knowledge-work-plugins repository, shows eleven keys: `preview` (a pre-join device check), `video`, `audio`, `share`, `chat`, `users`, `settings`, `virtualBackground`, `recording`, `caption` and `theme`. The guide marks `recording` and `caption` as requiring a paid plan.

```javascript
const config = {
  // ... other config
  featuresOptions: {
    preview: { enable: true },        // Pre-join device check
    video: { enable: true },
    recording: { enable: false },     // Requires paid plan
    caption: { enable: false }        // Requires paid plan
  }
};
```